Marta runs a two-person pottery studio and sells her pieces through a small website. She wants to sort out the site's legal pages and its visitor consent notice, and she would rather do it in a conversation with Claude than in a series of forms.

The Claude marketplace lists a plugin for this work, titled "iubenda: Privacy policy & cookie banner". Its summary line reads "GDPR and CCPA compliance: cookie consent, cookie scanner, and terms and conditions". GDPR is the General Data Protection Regulation, and CCPA is the California Consumer Privacy Act. The plugin's purpose is to let a user handle a website's privacy compliance by asking Claude. Marta selects "Add to Claude" on the listing at claude.com/marketplace/plugins/iubenda and then describes to Claude what she wants done for her site.